An advisor can't be less capable than the executor model it advises. That rule governs the beta advisor tool on Claude Platform, and it explains why a request pairing a Claude Mythos 5.2 executor with a Claude Mythos 5.1 advisor fails with a 400 `invalid_request_error`. A Claude Fable 5.2 executor with a Claude Fable 5.1 advisor fails the same way, as does either executor with any other outside model. For these two executors, the valid advisor IDs are `claude-fable-5-2` and `claude-mythos-5-2`.